**When `organization_id` is mandatory in the Plugins API**

`organization_id`, the query parameter that picks the organization for a read in the Admin API's Plugins API, is required on every call for one kind of Claude Enterprise Compliance Access Key: a key with no organization of its own. Its value is a linked organization's UUID or `org_`-prefixed ID. A different limit applies to a key restricted to one organization, which reads that organization and no other.